`prefix_mismatch_behavior` deserves an explicit value in every production deployment that uses Claude's preserved thinking. The field governs what follows when the prefix check finds that the conversation before a replayed `thinking` block has changed, and its modes are `"error"` and `"drop_block"`. Its default differs by model and by surface, so an omitted value does not mean the same thing everywhere. Setting the value is half the job; the other half is monitoring the mismatch entries or the 400 errors.